# Deciding whether your client and budget are ready for async tools

Async tools in Claude Managed Agents (beta) suit agents that would otherwise go silent during slow tool calls: the agent starts calls from short scripts and stays responsive. You enable them at session creation and can't change the setting afterward, so settle these questions first.

**Do you serve calls with `EnvironmentWorker` or the session tool runner?** Upgrade to the newest version before enabling the feature. Then review `max_concurrent_calls` (TypeScript `maxConcurrentCalls`, Go `MaxConcurrentCalls`), the option for how many calls execute at once.

**Does your interface lock at `requires_action`?** Unlock it. Users can send messages with calls still open. Nor should you treat that state as a full stop, because the thread may return to `running` after partial answers or none at all.

**Can you absorb more tokens?** Every model request includes, as input tokens, the definitions of two server-provided tools, one for starting scripts and one for waiting. Whenever a script emits output, the agent may read it through another model request.

**Do you need spending held to an exact figure?** A session budget, which must be set in the creation request, is checked before each model request and each time a script makes a call. Since open work may carry on at the cap, list cost can exceed the amount you set.

**Will your code receive sessions made elsewhere?** Inspect `async_tools` on the session response (`asyncTools` for Java and PHP, `AsyncTools` for C# and Go) and choose the answering logic from it, accepting any `type` or field you haven't seen before.

**How do you spot failures?** If you look only at `stop_reason`, add `stop_details` from idle events and the `session.error` events.